Bringing a fork's upstream into a session that is already running with one repository became possible under the Claude Code 2.1.282 changelog, which allows attaching a repository owned by a different GitHub owner, even when Slack was where the session began. Repositories hosted on non-GitHub Git servers also received "Open repository" and "Open compare page" links in the repository menu. Both additions apply to Claude Code cloud sessions.